**Q: I'm labeling event types for our log viewer and a few names from the Compliance API feed are cryptic to me: project tags, project viewed, "pubsec identity" and "CLI plugin exec policy". What does each mean?**

All four are activity types returned by `GET /v1/compliance/activities`.

`claude_project_tags_updated` means the tags on a Claude project were changed: a value was set or changed for some tag keys, or removed for others. `claude_project_viewed` means a Claude project was viewed. `claude_pubsec_identity_configured` means the SAML IdP (identity provider) configuration was updated for a public sector organization. `cli_plugin_exec_policy_updated` means an admin set or cleared the per-op permission ceiling for a plugin CLI.

Any of these exact strings works as a value for the `activity_types[]` filter.